**From platform detection to a real test notification**

A real test notification sent to the developer's device is the proof that a push integration works, and it comes at the end of a fixed sequence: detection of the project's platform, installation and initialization of the OneSignal SDK, and setup of push credentials. Pointing Claude at the project is what begins that sequence in Claude Code when the OneSignal plugin is installed.